`setManualFiatValue` is the TRES Finance GraphQL mutation that the tres-asc845-swap-reprice-skill uses to write a new fiat value to an inflow subtransaction, after the user confirms. It takes three variables: `$id: ID!`, `$newFiatValue: String!` and `$currency: String`. The new value must be passed as a string. In the skill's version of the call, the response returns the subtransaction's `id`, `fiatValue` and `isManualFiatValue`.

```graphql
mutation SetManualFiatValue($id: ID!, $newFiatValue: String!, $currency: String) {
  setManualFiatValue(id: $id, newFiatValue: $newFiatValue, currency: $currency) {
    subTransaction {
      id
      fiatValue
      isManualFiatValue
    }
  }
}
```